A research agent for a travel-planning app piles up old tool results over long runs, and its developer has been trimming the conversation with hand-written cleanup code. She wants the platform to do the trimming, and she wants to know how that is treated for data retention.

Context editing on the Claude API handles this job. It is enabled by sending `context_management` in a `/v1/messages` request, and it covers two kinds of edit: tool use clearing and thinking clearing. The edits are applied in real time.

Context editing is eligible for zero data retention (ZDR) under both Legacy ZDR and EFS ZDR. It is not eligible for HIPAA readiness, the arrangement that safeguards protected health information (PHI). The two eligibility lists are separate, and context editing appears on only the ZDR one, so PHI should not go through it.